A museum's audio-guide script writer has sat unused for months. A new developer opens it to prepare an exhibition and finds that one job names `claude-opus-4-1-20250805` and another names `claude-opus-4-20250514`.

Those IDs belong to Claude Opus 4.1 and Claude Opus 4, the latter sometimes called Opus 4.0. Both are retired on the Claude API, which means that they are no longer available: Opus 4 since June 15, 2026 and Opus 4.1 since August 5, 2026. Amazon Bedrock and Claude Models on Google Cloud (Google managed) keep separate schedules. One replacement is suggested for both models, Claude Opus 5.6. The developer sets each job's model to `claude-opus-5-6`, and gives the same answer to a curator who still asks for "opus 4" by name.